An operations manager at a growing design studio is bringing on several new hires, and a request to add one more fails. She counts the people who have already joined, and the number seems too low to have hit any ceiling.

The Claude API's Organization error she received is `org_member_limit_exceeded`, returned with HTTP status 400. It means the organization has reached the member limit that Anthropic set for it. Pending invites count toward that limit, so invitations that are still outstanding take up room just as current members do. Her count should include both groups.

The error's `details` field holds an `OrgMemberLimitExceededErrorDetails` object, which carries `error_code: "org_member_limit_exceeded"`, so her onboarding script can identify this case by that exact string.